**Groups whose members the Claude API cannot change**

Some RBAC Groups in a Claude Enterprise organization have a membership that no Claude API call can alter: the ones an identity provider provisioned. A script that removes Users with the beta Remove RBAC Group Member endpoint (`DELETE /v1/organizations/rbac_groups/{rbac_group_id}/members/{user_id}`) therefore cannot take anyone out of them. These groups are identified by their source type, which is `"scim"`. The RBAC Groups API itself serves Claude Enterprise organizations and no others.